Objects in `slab/` are evidence of one thing in an Enterprise Frontier Safeguards (EFS, in beta) customer-owned bucket: Sealed Safety Data is arriving. They say nothing about whether Transcripts or Safety Cases arrive. Their value also drops on a shared bucket. When a different workspace already sends data there, new objects don't show that your workspace's storage change has taken effect. In that situation, ask your Anthropic account team before the workspace carries real traffic.